A problem that demands a long chain of reasoning in one turn, or a full book draft in one reply, can outgrow 128,000 output tokens. A synchronous Messages API call cannot be stretched with extended output, because that beta feature runs only through the Message Batches API. Submitting the request as part of a batch with the `output-300k-2026-03-24` header allows up to 300,000 tokens on a model such as Claude Opus 5.5. Claude Sonnet 5.6 and Claude Opus 5.6 remain limited to 128,000.